A freelance consultant helping a client finds a document number scribbled in an email and cannot tell whether it refers to money owed to the client or by the client. She has no record of the blockchain payment at hand.

The `tres-invoice-bill-matching` skill, part of the TRES Finance plugin for Claude Code, can still start. It requires at least one of two inputs and accepts both together. The first is a transaction hash (such as `0x…`), the best case because it pins the match immediately. The second is an invoice or bill identifier, either the numeric internal ID or the human-facing `invoiceNumber` or `billNumber`. When the user is unsure whether an identifier is an invoice or a bill, the skill tells Claude to accept it and try both lookups.